# Find the mistake: three flawed Linked billing plans

Each plan below concerns an OAuth app that uses Linked billing, the beta Claude API feature that bills a product's Claude usage to the customer's own Claude organization.

**Plan 1: "Switch the default workspace, refresh all tokens right away, done."**
Several steps are missing. First make the operator service account a member of the new workspace. Click **Change workspace** on the **Client authentication** tab, select the workspace and click **Save**. Pause for a few minutes, since an early refresh can return tokens that still run in the earlier workspace. Next, refresh every customer who has a refresh token, and have those without one approve again with the same scope. Finally, archive the earlier workspace if it's no longer needed.

**Plan 2: "We archived the old workspace too soon, so every customer must be unlinked."**
Customers without a refresh token lose their access token within a few minutes, yet they remain linked after a new default workspace is chosen. They approve again, which means repeating the original approval with their existing user profile and no unlinking first. Customers who had a refresh token are the ones who link again, through the separate procedure for linking a customer again. Stop refreshing them at once.

**Plan 3: "The operator service account was archived, so tonight a script calls the unlink endpoint for everyone."**
The endpoint needs the archived account and can't do the job. Unlinking each customer is indeed the first recovery step, but it happens in the Claude Console. The timing is also wrong: a person with the Admin or Billing role at each customer has to link again, so agree on a time with them before you begin.